**Does `grade` have to be pass/fail? My LLM judge gives scores with reasons, and I'd like to keep both.**

Pass/fail is only one of three allowed shapes. In the `results.jsonl` file of a `/claude-api build-eval` runner for a Claude app, `grade` may be a bool, a number, or a dict of the form `{metric_id: number}`.

Your judge's reasoning has its own place. An optional `explanation` field, shaped `{metric_id: str}`, is meant for judge rubrics. It sits beside `grade` as a sibling and is not nested inside it. Here is a fragment of a row, using an example metric id:

```json
{
  "grade": {"accuracy": 1.0},
  "explanation": {"accuracy": "Gives the correct refund window."}
}
```